# Questions and Answers: Status and Retention of Self-Hosted Memory Stores

**Is the feature generally available?**
Memory stores in self-hosted sandboxes are part of Claude Managed Agents, which is in beta on the Claude API. The beta header is `managed-agents-2026-04-01`. A memory store is a persistent set of memory files that a session's agent reads and edits.

**Does Managed Agents qualify for zero data retention?**
In general it does not qualify for zero data retention (ZDR). The exception covers self-hosted Managed Agents under Legacy ZDR.

**How long does a session transcript last?**
A session is a stateful resource, and its transcript persists until you delete it.

**Where do memories live after a sandbox is gone?**
The lasting copy is in the memory store. A self-hosted worker, meaning the process you run to serve sessions, only holds a local copy. It creates the store's `mount_path` directory (for example `/mnt/memory/user-preferences`) when it claims the session and removes the directory when it finishes with that session. For this reason a setup that gives each session its own sandbox needs a writable `/mnt/memory` in the image and no bind mount to the host.

**Should I create a store's directory in advance?**
Leave that to the worker. Finding anything at the path, including an empty directory, makes it fail the work item.

**How many stores can a session use?**
Up to 8, listed in `resources` (`Resources` in C# and Go) at session creation, exactly as for cloud sessions.